In Claude Managed Agents (beta, header `managed-agents-2026-04-01`), `user.custom_tool_result` is the second of two steps that cancel a running custom tool call in a session with async tools. The client first stops the work in its own code, at a time limit or at a user's request. Then it sends the event with `is_error` set to `true`. The field is `isError` in Java and PHP and `IsError` in C# and Go. The text says that the client stopped the call and whether the outcome is known. A call still waiting for confirmation is denied instead.